SEP-1686, the Model Context Protocol (MCP) Tasks proposal created on 2025-10-20, stated that it directly supports what Amazon's code migration team wanted: a single common solution applied across many tools in its MCP servers. The pattern was native polling of tool state at the data layer. With it, a tool could be pushed to the background without blocking other tasks in the chat session, while polling and result retrieval stayed deterministic. The proposal is a historical record of the experimental tasks feature in the `2025-11-25` specification.